**Access Transparency was just enabled for us, but axt-verify gets 404s everywhere and exits 3. Did I set it up wrong?**

That result is expected at this stage. Your transparency log, a beta feature read through the Compliance API, is created only when Anthropic records the first Access Transparency event for your organization after enablement. Before that event, all transparency log endpoints answer `404`, and `axt-verify` ends with status `3`, meaning the run could not complete.

Watch your Activity Feed to know when this stops being normal. If the endpoints are still returning `404` more than a few days after the first Access Transparency event shows up there, escalate. Do so whether or not that event includes a `transparency_log_leaf_index` field.